`CLAUDE_CODE_NO_FLICKER` is an environment variable that turns on fullscreen rendering, Claude Code's flicker-free research preview mode, when you set it to `1` before starting the CLI:

```bash
CLAUDE_CODE_NO_FLICKER=1 claude
```

It is an alternative to running `/tui fullscreen` inside a conversation. Having the variable set in your shell doesn't lock you in, because `/tui default` still switches to the classic renderer.